If creating a Claude Doc fails, Claude builds that document as Design pages and says nothing to the teacher about Docs. Otherwise it starts with the lesson plan, reads that first Doc back, and then writes the others. Titles combine the lesson with the name of the document. Content is carried over in full from the lesson file `lesson.json` in its original order, so phase headings retain their minutes and a `number_line` block is inserted as a picture. This procedure belongs to the `k12-lesson-plan-creation` skill in Anthropic's anthropics/k12-teacher-skills repository.